A staff accountant doesn't want half-broken trial exports piling up in her company's report list while Claude works out how to run an unfamiliar one.

Two principles in the tres-report-create skill, part of the TRES Finance plugin for Claude Code, address this. The first is to validate before executing: the tres-mcp tool `validate_query` catches argument, type and selection mistakes without creating a junk report, so Claude runs it on the assembled GraphQL query first.

The second is to start minimal. Claude triggers with just the export parameters (`exportFormat`, `exportName`, `currency`, `outputFormat`) and lets the error messages show which extra filter the report generator requires. If a report answers "must select exactly one asset class", for example, Claude adds that filter and nothing more.